Two days passed without an answer, so a startup founder on the Claude Max plan considered filing her problem with Anthropic support again, hoping a fresh request would get noticed sooner. Doing so tends to backfire. A second request about the same problem becomes a duplicate that the support team has to re-triage, and that usually slows the answer down. The rule is one conversation per issue. To nudge a stalled case, she should write a reply inside the existing conversation, either in the support messenger or by answering the email copy. That reply moves the conversation back into the queue with its history intact.